**Questions and answers about Notra's workflow and supporting tools**

*What does Notra say it does?*

In its Claude Marketplace listing, Notra says that it helps teams understand how their brand appears in AI search and that it lets them make improvements.

*How does the listing describe the process?*

It gives the steps in one sentence: "Create buyer personas, test the conversations they have with AI assistants, see who gets cited instead of you, and then produce content and suggest backlinks to change the outcome." A buyer persona is a profile representing a prospective customer, and a backlink is a link to a site from another site. Producing content and suggesting backlinks come last, after a team has seen who is cited in its place.

*Which tools refer to the brand and to posts?*

The Notra plugin for Claude lists three brand identity tools, which are `generate_brand_identity`, `get_brand_identity` and `delete_brand_identity`. Three more are named for posts: `create_post`, `generate_post` and `delete_post`.

*What tools cover projects, schedules and event triggers?*

Projects have `create_project` and `delete_project`. For schedules the plugin lists `create_schedule` and `delete_schedule`, and for event triggers it lists `create_event_trigger` and `delete_event_trigger`.

*Are there tools for skills, integrations and chats?*

Yes. Skills are covered by `create_skill` and `delete_skill`. The integration tools are `create_github_integration` and `delete_integration`, and the plugin lists `create_chat` for chats.